Connectors let Claude work directly with a user's systems, which makes Claude more powerful. The setup is one connector for each tool that Claude should use. Permissions and access remain under the user's control. Connecting tools this way is one of the setup steps for building a campaign brief in Claude Cowork, along with choosing a working folder.